**Briefing: the Claude Team plan minimum drops to two seats**

On July 16, 2026, Anthropic posted a changelog entry on claude.com titled "Team plans start at two seats." The entry announced that a new Claude Team plan can be purchased with as few as two seats. Before the change, the smallest Team plan that a customer could buy had five seats.

The Team plan is a business plan for Claude, and it is ordered as a number of seats. Under the old rule, a small team that wanted a business plan had to pay for five seats. Anthropic's stated purpose for lowering the floor from five to two was to let a small team get a business plan without paying for five seats.

The announcement describes the change in terms of new Team plans, and it attaches two conditions to the lower minimum. First, the purchase has to be made on claude.ai. Second, the buyer has to be in one of the locations where the Team plan is available. When both conditions hold, the minimum order for a new Team plan is two seats.

In summary, the July 16, 2026 change replaced a five-seat minimum with a two-seat minimum for new Team plans bought on claude.ai, wherever Anthropic makes the Team plan available.